`session_actor`, `api_actor` and `user_actor` are the three possible `type` values of the `created_by` object in Claude Managed Agents memory stores (public beta). That object appears on each memory version, the immutable snapshot written when a memory (a stored text file) is created, modified or deleted, and it identifies the actor behind the change. A Python example that reads it:

```python
version = client.beta.memory_stores.memory_versions.retrieve(
    version_id, memory_store_id=store.id
)
print(version.created_by)
```